Tomasz is exposing two internal functions from a hotel booking system to an agent. In his codebase they are called `rooms.lookup` and `rate check`, and he'd like to copy those labels across unchanged.

Neither label fits. In the `anthropic_beta_agent` resource of the Anthropic Terraform provider, which defines a Claude Managed Agents agent, a custom tool's name (`tools.custom.name`) must be 1-128 characters long and made of letters, digits, underscores and hyphens. A dot and a space are outside that set. The name must also be unique, so his two tools cannot both be called `lookup`.

He replaces the punctuation with allowed characters and gives each tool its own name:

```terraform
tools = [
  { custom = { name = "rooms_lookup" } },
  { custom = { name = "rate-check" } },
]
```

Digits are allowed too, so `rooms_lookup_2` would also be valid.